**Whole grants and child-by-child grants in srt's Windows profile grant**

Anthropic Sandbox Runtime's profile grant (Windows, alpha) normally covers a listed directory whole, with one inheriting entry, so later installs there are readable at once. Where an excluded path could lie beneath, the directory can only be listed and passed through, and its children are granted one by one. That applies to `.cargo`, `.config\git`, `.gradle`, every child of `%LOCALAPPDATA%` and of `%LOCALAPPDATA%\Microsoft`, and every application directory directly under `%LOCALAPPDATA%\Programs` and `%LOCALAPPDATA%\Microsoft\WinGet\Packages`, where an application may keep an embedded browser profile. `Programs\nodejs`, VS Code, `pnpm` and Volta are among them.